### Which geo values can the usage report filter on?

*I guessed at region codes for narrowing Claude usage by where inference is routed. Before I guess more, what's accepted?*

The `inference_geos[]` filter on `/v1/organizations/usage_report/messages` (legacy Usage and Cost API, Claude Console organizations) accepts exactly three values: `global`, `us`, and `not_available`. The dimension behind it, `inference_geo`, lets you track data residency controls and verify geographic routing across your organization.

To see every geo per model, group on both dimensions. To see just one geo, filter on it:

```text
group_by[]=inference_geo&group_by[]=model
inference_geos[]=us&group_by[]=model
```

`not_available` covers models released before February 2026 (prior to Claude Opus 4.6 and Claude Sonnet 4.6), which don't support the `inference_geo` request parameter. Requests need Admin API credentials.